**Q: I stripped system-role messages and rewrote the system prompt for one turn on Claude Opus 4.7. When I go back to my main model, do I keep the rewritten version?**

No. Once you are back on a Claude model that accepts `role: "system"` messages, send the full stored history again with the original system prompt and tools. Models with preserved thinking run a prefix check, which a thinking block fails if `system`, `tools`, or an earlier message has changed. Carrying the rewritten version forward can fail that check and return a 400 error.

The detour itself is fine. On the Claude API, these temporary changes are safe on models without preserved thinking, such as Claude Opus 4.7, because the prefix check skips those models and their blocks.